At a game studio, tools lead Sofia was estimating how long it would take to get Claude Code working well. The studio's engine carries large binary assets, and artists and designers contribute to the codebase alongside programmers. She wondered whether general setup advice would be enough.

According to Anthropic's May 14, 2026 article on Claude Code in large codebases, non-traditional setups require additional configuration work. Anthropic names three examples: game engines with large binary assets, environments with unconventional version control, and non-engineers contributing to the codebase. Sofia's studio matches two of them.

The reason lies in the product's design. Claude Code is built around environments where engineers are the primary contributors, the repository uses Git, and directories follow standard structures. Anthropic states that its large-codebase guidance assumes such a conventional setup, so Sofia should add time for extra configuration to her estimate.